**Q: Comparing two loops in Anthropic's tool-using agent tutorial, I noticed one passes `tool_choice` and the other doesn't. Oversight?**

The difference lines up with how each Python loop reads Claude's response. Both call `claude-opus-5-6` through the Messages API. The simpler loop picks out only the first `tool_use` block (Claude's request to run a tool), and it sends this argument on every request, the initial one and those inside the loop:

```python
tool_choice={"type": "auto", "disable_parallel_tool_use": True}
```

The other loop is written for parallel tool calls, where one response may contain several `tool_use` blocks. It leaves `tool_choice` out entirely, iterates over `response.content`, and processes every `tool_use` block it finds. If you drop the argument from your own loop, switch to the iterate-over-everything handling as well.